A sole sysadmin at a small accounting practice has been told that the Claude Office add-in needs an identity in the practice's own directory, and he isn't sure where to click or how many things to create. The claude-for-msft-365-install plugin gives the path: open the Entra admin center at `https://entra.microsoft.com`, go to *App registrations*, choose *New registration*, and make the app single-tenant.

One app is the simplest arrangement. It plays two parts: the client, meaning that the add-in signs in as it, and the resource, meaning that the practice's backend validates tokens audienced to it. An organization whose policy requires it can split these parts into two apps. With no such policy, the sysadmin can register one single-tenant app and move on to its redirect URIs and permissions.